Nobody at a small plant nursery remembers why the script that writes care cards for new stock includes `speed: "fast"`. It has run on Claude Opus 4.6 without complaint, so the line stayed. Now the script is headed for Claude Opus 5.6 on Claude Models on Google Cloud (Google managed).

The line is harmless only on the old model. Claude Opus 4.6 can accept `speed: "fast"` and still run the request at standard speed. Claude Opus 5.6 treats it as a request for fast mode, and where the model has fast mode, as on that Google Cloud offering, such requests are billed at premium prices. Where it lacks fast mode, they return an error.

To stay at standard speed, the nursery's developer removes `speed` from the Messages API request before switching, along with the `fast-mode-2026-02-01` beta header if the script sends it.